**Anthropic "linked cloud accounts": is it literally an account on every cloud?**

Only on AWS. The name is a general term, and the unit that you link to your Anthropic organization changes with the cloud:

| Cloud | What you link |
| --- | --- |
| AWS | An account |
| Google Cloud | A project |
| Microsoft Azure | A subscription |

You enter that unit's ID in the Verification Portal, and someone who administers it runs a short setup in your cloud. For example, if you start using Claude in a second Google Cloud project that needs the same Anthropic programs, you link that project too. Each one can be linked to one organization at a time. The default limit is 10 on each cloud, shared by organizations that are linked together in the portal.